Employees at Klaviyo can easily find useful dashboards and custom tools that other teams created, and can build their own versions rather than begin from nothing, by the account of one of the company's AI architects. That account credited Claude's Explore page with having "meaningfully helped" Klaviyo search and manage artifacts, the items people make by describing them to Claude, across the enterprise. The speaker was Kyle Jiang, whose title at Klaviyo was given as Lead AI Architect, AI Apps & Platform.